**The `worker` container log after a failed startup check**

The `worker` container, which runs the agent's shell and file tools in a self-hosted Claude Managed Agents sandbox on Kubernetes, reports a failed startup check by logging `refusing to start: this pod can still reach` and then an address. Two common causes to examine:

- The network plugin isn't enforcing policies for that address's IP version. It has to, and IPv6 is no exception.
- A network policy or host firewall rule of your own opens the address. Exclude sandboxes from that rule.